**How do I tell that my Claude agent is done calling tools, and where's the actual answer in the response?**

Check `response.stop_reason`. In a traditional tool calling loop with the Claude API, the value `"end_turn"` is the signal to leave the loop. The response's `content` is a list of blocks, so the answer has to be pulled out of it. With the Anthropic Python SDK, this expression takes the text of the first text block:

```python
if response.stop_reason == "end_turn":
    final_response = next(
        (
            block.text
            for block in response.content
            if isinstance(block, (BetaTextBlock, TextBlock))
        ),
        None,
    )
```

The second argument to `next` makes `final_response` equal `None` when no text block is present. Only the first text block is returned. `TextBlock` is imported from `anthropic.types` and `BetaTextBlock` from `anthropic.types.beta`.